**Is the `ant` trace headers-only? I need to check a payload.**

*I pass a name in my YAML and a different one with `--name`, and I want to see which was sent. The sample trace I saw listed only headers, so I figured bodies are skipped.*

Bodies are included. The `--debug` flag of the `ant` CLI prints headers and body for the outgoing request, and headers and body for the response too, with API keys redacted. Try it on the beta agents resource:

```bash
ant --debug beta:agents create --name "From Flag" <<'YAML'
name: From YAML
model: claude-opus-5-6
YAML
```

The trace appears on stderr. Flags take precedence over a stdin document when the two are merged, so the request body should carry `From Flag`.